No object lifecycle management, decoupled event-driven code, predictable access patterns and "Learn once, apply everywhere" are four benefits claimed for the design of the Zoom Video SDK. Each is tied to a design choice, in the same order: one singleton instance per feature, observer-style delegate callbacks, tree-structured navigation, and use of the same pattern everywhere. The claim comes from the Zoom plugin's SDK Architecture Pattern guide, found in the video-sdk skill in Anthropic's knowledge-work-plugins GitHub repository.